**Keyboard shortcuts and press sequences in the browser toolset**

A shortcut such as "ctrl+a" or "cmd+shift+p" is written for the Claude Messages API browser toolset with "+" between the modifiers and the key. Several presses in a row are separated by spaces instead, so "Backspace Backspace Delete" means two Backspace presses followed by Delete. Familiar names work for individual keys, among them "Return", "Tab", "Escape" and "BackSpace". The action that reads this notation and presses the keys is `key`, delivered in a `BrowserKeyToolUseBlock`.